Who resends a refused Claude API request to a second model when the client is written in Rust? The answer depends on the platform. If the platform lacks the server-side option, your own code performs the retry on the fallback model, because the beta `anthropic` crate has no refusal fallback middleware to do it. If the platform has the option, use it: the server-side feature is called `fallbacks`.